Developers building on Amazon Bedrock, Claude Platform on AWS, Claude Models on Google Cloud (Anthropic managed), or the Claude API can all render a Claude Managed Agents response as a live preview during generation. On every one of these platforms the capability has beta status. The feature is named event deltas, and the beta header associated with it is `managed-agents-2026-04-01`.